A cluster can hold a research preview install of a Claude Enterprise MCP tunnel that still runs Helm chart 2. If an upgrade targets that install by name and the deployment goes through Argo CD or applied `helm template` output, the newer chart simply replaces it, with nothing to stop the change. The chart to keep away from such an install is chart 3. Confirming that the named install isn't one of the earlier versions comes before any Helm preparation.